Prompt cache reads on Claude Platform are priced as a share of the model's base input price, and the share depends on the model. It is 2.5% on Claude Fable 5.2, Claude Mythos 5.2, Claude Fable 5.1 and Claude Mythos 5.1. It is 5% on Claude Opus 5.6, Claude Opus 5.5, Claude Sonnet 5.6 and Claude Sonnet 5.5. Other models, such as Claude Sonnet 4.6, charge 10%.